**Q: So I've got `myapp.test` in `/etc/hosts` pointing at my dev server on port 3000. srt won't let allowed names resolve to loopback, so how do I make an exception?**

Allow-list both the name and the IP literal in `network.allowedDomains`:

```json
["myapp.test", "127.0.0.1:3000"]
```

Anthropic Sandbox Runtime (srt) has no separate carve-out list. Its resolved-address check, which screens what allowed hostnames resolve to, leaves alone allowlist entries that are IP literals. A hostname may also resolve to an otherwise-denied address when that literal, on that port, is itself in `allowedDomains`, since the name grants nothing the literal does not. An IP literal in `deniedDomains` still wins. `localhost` and names under `.localhost` resolve to loopback or an allow-listed literal and nothing else.